A backup archive from a comic-book pricing service turns up in a public storage bucket, and it contains the private key that signs the agents' tokens. The on-call developer asks whether the gradual yearly key swap applies.

A leak has its own rules. On self-hosted Claude Managed Agents, handle the server side of a leaked agent identity key right away:

1. Publish a key set that holds only a new key.
2. Clear the cache of the web host that serves the public keys.
3. Restart every server with the new key.

The leaked key must stay out of `published_key_files`. To verify the switch, check that each server logs the new key's ID as `signing_key_id`. The MCP servers and gateways that receive the tokens need action too, since they accept the leaked key until they get the new set.